How should an agent's tools be written in HCL? A developer on a cinema-listings assistant knows the Claude API request by heart and starts retyping it field by field into a Terraform file.

The Anthropic Terraform provider, currently in beta, has its own shapes, which can differ from Claude API request bodies. The `tools` of a Claude Managed Agents agent show the difference. Each entry is keyed by the tool type, so the type name is the key of the object:

```hcl
{ agent_toolset_20260401 = {} }
```

Because such differences exist, request bodies shouldn't be copied into Terraform code. The right arguments are on each resource's page on the Terraform Registry and in `docs/resources/` of the `anthropics/terraform-provider-anthropic` repository. That repository's `examples/` directory has working configurations that the developer can adapt for the listings agent.